# Reply to a colleague starting a browser project

Hi Dana,

You asked whether your booking assistant should use Claude's browser use tool, and where to begin if so.

On fit: you described a site that assembles its pages with JavaScript, and you want Claude to click and fill things in. Both points favor browser use, which is meant for acting on webpages and for content built by JavaScript. If you only wanted Claude to read pages that you point it to, or to look for sources on the web, I would send you to the web fetch tool and web search tool instead. Those are server tools, which means that the API runs them and you have no browser to operate.

Browser use differs on exactly that point. Anthropic defines it as a client toolset, declared with the type `browser_toolset_20260801`. Claude returns calls, your application runs each one against its own browser automation, and nothing runs on Anthropic's side. Plan on supplying the browser.

You have three ways to start:

1. Use the browser toolset class in the Python or TypeScript SDK. It is in beta.
2. Build on a partner's integration.
3. Handle the tool calls in your own code.

Before you deploy, think through the security side. Claude will be working on live pages, so treat whatever a page supplies as untrusted input. Its actions can also have real effects, which matters for an assistant that presses buttons on a booking site.

Best,
Ren